Rendering is one reason to promote an action from bash to a dedicated tool in an agent built on the Claude API: some actions benefit from custom UI. Claude Code offers an example. It makes question-asking a tool of its own, so a question can render as a modal, present options, and block the agent loop until it is answered.